# Review: a proposed Claude Code policy rollout

The plan under review covers managed settings, the organization-level values that override local developer configuration in Claude Code and limit the tools, commands, servers, and network destinations Claude can reach.

```text
1. Enforce policy on Windows via HKCU\SOFTWARE\Policies\ClaudeCode
2. Put blocked actions in permissions.deny; teams may remove entries locally
3. Set availableModels centrally; teams add more in project settings
```

**Line 1: change requested.** The HKCU key is writable without elevation, so a user can alter it. Treat it as a convenience default, never as the enforcement channel. It is also last among the four sources that Claude Code checks: server-managed settings are highest (all platforms), plist or HKLM registry policy is high (macOS and Windows), the `managed-settings.json` file is medium (all platforms), and HKCU is lowest (Windows only). Move the policy to one of the first three, delivered from the Claude admin console, an MDM (mobile device management) system, or a file on disk.

**Line 2: incorrect assumption.** Array settings such as `permissions.allow` and `permissions.deny` merge entries from lower-precedence settings into the managed settings that apply. Teams can extend the managed deny list, but they cannot remove anything from it.

**Line 3: also incorrect.** `availableModels` does not merge. For `availableModels`, `fallbackModel`, and `modelPicker`, the managed value replaces lower layers, so entries added in project settings will not be combined with it. List the full set in the managed value.

**General note.** The plan should state that managed values take precedence over user and project settings, apart from a few security-sensitive exceptions.